**The `limit` parameter of List Compliance Roles**

`limit` is an optional numeric query parameter on `GET /v1/compliance/organizations/{org_uuid}/roles`, the List Compliance Roles endpoint of the Claude Compliance API. It sets the maximum number of results that a request returns. When it is omitted, the default of 500 applies. The smallest value allowed is 1 and the largest is 1000.

```
GET /v1/compliance/organizations/{org_uuid}/roles?limit=100
```

The request above asks for at most 100 roles.